A product manager has picked a model with a good reputation and asks whether the safety work is now finished. Balyasny Asset Management takes a different view, according to Chief AI Officer Charlie Flanagan in a September 17, 2026 Anthropic interview. The firm treats safety as a product and operating-model question, not a one-time model-selection exercise, and it puts controls around the model rather than assuming the model itself is the control. It asks what data a model can access, what tools and actions are open to it, what must remain human-approved, and how failures will be noticed. Its controls are approved data boundaries, least-privilege access, tool-level permissions, logging and traceability, human review for material outputs, and clear escalation paths for edge cases. It also tests adversarial and failure scenarios before broadening access.